**Q: Gerrit change status isn't showing in my Code session. The repo is on googlesource.com. Do I need to sign in somewhere?**

No sign-in is involved. Claude Desktop on third-party (3P) itself reads the status of a Code session's pull requests, GitLab merge requests, and Gerrit changes, and it reads a Gerrit change on a `googlesource.com` host without signing in.

What it needs is permission from the egress allowlist. The read happens only if `allowedEgressHosts` allows the change's review host, which has this form:

```
<name>-review.googlesource.com
```

Check that your administrator's list allows that host. Also ask whether `disableNonessentialServices` is set to `true`, because that setting stops the Gerrit reads along with the GitLab ones.